**I want to log each refusal the moment it happens in my Claude Managed Agents app with async tools. Is there an event for that?**

No event is guaranteed. In this beta, only an idle event reports a refusal. While a script is still working, nothing reports it, and if the agent reads a message first, the refusal goes unreported by any event.

When no script is open, the idle event after a refusal can have `end_turn` as its reason. Its `stop_details` field then reports the refusal only if the refusal came with a category or an explanation. The field is `stopDetails` in Java and PHP, and `StopDetails` in C# and Go.